**Stating a color preference once**

Dahlia owns a florist shop where everything from the awning to the invoices is pink. Each time she asks Claude for a chart of bouquet orders, she adds a sentence about the color she wants, and she is tired of repeating it.

Her charts are custom visuals, the diagrams, charts and interactive visuals that Claude builds inline in its responses, and they can be personalized. If she tells Claude "make all my visualizations pink," Claude will remember the preference. She states it as a general instruction about all her visualizations, and she can then ask for charts with a plain request such as "chart this data."

Custom visuals are in beta and available to all Claude users on web and desktop, in both chat and Cowork. They don't render on Claude for iOS or Claude for Android.